The Claude Desktop on 3P import (used when moving from Claude Enterprise to Claude Desktop on a third-party provider) doesn't bring over project knowledge files or chat attachments. A user's export never includes file contents, so chats keep the messages that mention a file but not the file. Users gather the originals and add them back to the project in Claude Desktop. The Primary Owner's organization export is the only export with file contents. It omits Word, Excel, PowerPoint, and PDF files that Claude created, and it should be kept as an archive.